**Channels work for my colleague who uses an API key, but not for me on our Team plan. Why would Claude Code treat us differently?**

The default depends on how each of you authenticates. Channels, the research preview feature that pushes outside events into a running Claude Code session, are blocked on claude.ai Team and Enterprise plans until an Owner enables them. With Anthropic Console API key authentication, they are permitted by default, which would explain your colleague's result.

The Console default has an exception: if that Console organization deploys managed settings, channels are blocked until the `channelsEnabled` key is set. In your case, ask an Owner of the Team organization to turn channels on.